Before connecting an MCP server, third-party tool, or other external integration to Claude Code, a Claude for Enterprise organization should check for itself how that service handles data. Separately, it should expect its seat assignments, account emails and similar administrative records to be kept under standard retention policies. Neither category is within the scope of Zero Data Retention (ZDR), even when the organization has ZDR enabled.